**A style rule that arrives late in a session**

Forty turns into a translation session, the application decides that replies should switch to formal address. Prompt caching on the Claude API matches on a prefix, so putting the rule into the top-level system prompt would discard the cached system content and history. On Claude Haiku 5.5, Sonnet 5.5 or 5.6, Mythos 5, 5.1 or 5.2, Fable 5, 5.1 or 5.2, and Opus 4.8, 5, 5.5 or 5.6, the rule can travel in `messages` with no beta header, as a mid-conversation system message:

```json
{"role": "system", "content": "Use formal address from now on."}
```